**Renewal deadlines and missed flags in ip-legal**

Upcoming IP renewal deadlines get flagged on the user's own cadence, says the closing note of the cold-start-interview skill in the claude-for-legal ip-legal plugin from Anthropic. The flags are drawn from the portfolio register, the plugin's record of the user's registrations. For a deadline that should have been flagged and wasn't, the note's instruction is to "treat a missed flag as a register gap to close." The agent credited with watching the register and raising these flags is named `ip-renewal-watcher`.